Dmitri was handed a key that belongs to no particular organization in his company's group of linked Claude Enterprise organizations. He borrowed a teammate's command for fetching a plugin release, which had nothing after the path, and asked whether it would work for him unchanged.

It needs one addition. On the Get Plugin Version endpoint of the Claude API's Plugins API, the `organization_id` query parameter is listed as optional, but a key with no organization of its own must always pass it. The value is an organization's UUID or its `org_`-prefixed ID. Every call from Dmitri's key therefore carries the parameter:

```bash
curl "https://api.anthropic.com/v1/organizations/plugins/$PLUGIN_ID/versions/$VERSION?organization_id=$ORG_ID" \
    -H 'anthropic-version: 2026-10-21' \
    -H "Authorization: Bearer $ANTHROPIC_API_KEY"
```